**What was next on YMCA South Australia's list for Claude?**

Anthropic's case study on YMCA South Australia named three near-term priorities. One was broader adoption through phased change management. Another was expanding custom skills for structured site autonomy, an emerging use case in which center managers use skills to flesh out new program concepts on their own: reviewing financials, checking organizational alignment, and turning rough ideas into well-structured proposals without corporate services involvement at the ideation stage. The third was packaging AI tools so that any staff member can access them. At the time of the case study, the organization had around 1,250 staff and had built more than 20 custom skills.